# How to try the token-weather mod for one Claude Code session

`token-weather` is a Claude Code mod, a plugin with a hooks module, published in the GitHub repository `anthropics/claude-code-playground`. It displays a live forecast of the context window above the prompt. These steps load it for a single session.

## Before starting

Make sure that the installed Claude Code is version 2.1.287 or newer. The repository's mods need at least that release, which is where mods load by default.

## Steps

1. Clone the repository.

   ```bash
   git clone https://github.com/anthropics/claude-code-playground.git
   ```

2. Move into the directory that holds the mods.

   ```bash
   cd claude-code-playground/claude-code/mods
   ```

3. Launch Claude Code and point the `--plugin-dir` flag at the mod's folder.

   ```bash
   claude --plugin-dir ./token-weather
   ```

The path `./token-weather` is relative, so the third command is run from the `claude-code-playground/claude-code/mods` directory entered in step 2.

## What to look for

Once the session starts with the mod loaded, look above the prompt, because that is where `token-weather` draws its context window forecast.

## Scope of this method

The `--plugin-dir` route is the repository's way to try one mod for one session. The Claude Code plugins documentation explains how plugins work and how to review a plugin before installing it.